Storage on a trivia-night app's trace collector starts filling faster in mid-December 2026. Looking inside, the developer finds whole quiz questions and answers from a question generator that had never appeared in traces. That generator talks to Claude in the chat-completions format.

A change to API tracing, the feature that exports OpenTelemetry spans for Claude API requests to a destination you configure, explains it. On December 15, 2026, API tracing began covering the OpenAI-compatible endpoint, `POST /v1/chat/completions`, with an `anthropic.chat.completions.create` span. A destination set to Full content also received the prompts and responses of those requests.

The app's destination uses Full content, so the generator's text now arrives along with its spans. That helps with debugging a badly worded question. If the extra volume is unwelcome, the destination's Full content setting is the thing to review.